Break reminders and quiet hours in Claude, both in beta on the Free, Pro, Max, and Ultra plans, are removed in different ways. Open Settings > Wellbeing, or Settings > Time and focus in the older Settings layout, in Claude on the web or Claude Desktop. To remove a break reminder, clear its dropdowns. To remove quiet hours from a particular day, click that day to deselect it.